An LG CNS Build Center project typically runs in pods of five to seven people: a Solution Owner, Architect, Engineers and DevOps. It starts with planning, where the team presents the project objective and intent to Claude and asks it to propose an approach. Once the direction is set, the work is decomposed into small, clearly scoped tasks defined in YAML. Context is chained through the local file system, so each stage's output is stored as files and passed to the next stage.